A developer at a logistics startup works in Claude Code's auto mode. Now and then the classifier refuses a command he considers fine, and he ends up scrolling back, copying the command and asking for it again.

Claude Code 2.1.89, released April 1, 2026, brought two remedies. The manual one: commands denied in auto mode began showing a notification and appearing under `/permissions` in the Recent tab, where pressing `r` retries them.

The automated one is the `PermissionDenied` hook, which fires after an auto mode classifier denial. His hook can return this value to tell the model that it can retry:

```
{retry: true}
```

The Recent tab suits occasional cases, while the hook suits denials that he wants his own script to react to.